**Q: I gather the correctness checks in an agent-run modernization should be automatable, with no person needed to evaluate them. Have I got that right?**

You have. Anthropic's guide "How to prepare for AI-driven code modernization projects" calls these checks the certificate: the set of conditions or tests that every modernization change must meet. Each condition should be checkable without a human in the loop. That lets the agentic workflow, the Claude Code workflow producing the changes, iterate on a change until it meets the certificate, or flag the change for human review if it cannot. When choosing conditions, the authors advise picking those that give the strongest cumulative evidence that a change is correct against the target, meaning the tech stack and behavior the modernized code must have.